# Predict the call: tracing gateway URLs in self-hosted Claude Managed Agents

Under `inference.provider: gateway`, a self-hosted Claude Managed Agents server builds each model call from a URL, a request format, a streaming switch and a model map. Read each configuration, decide where the call goes, and then check the trace.

**Case 1**

```yaml
inference:
  gateway:
    url: https://llm.example.com/model/{model}/invoke
    format: bedrock-invoke
```

`inference.gateway.streaming` is absent, and its default for `bedrock-invoke` is `false`. The server makes the non-streamed call to the configured URL, where `{model}` marks the position of the model ID.

**Case 2:** the same, with `streaming: true` added.

The server appends `-with-response-stream`, so the URL pattern becomes `https://llm.example.com/model/{model}/invoke-with-response-stream`. Replies now arrive while the model is producing them.

**Case 3**

```yaml
inference:
  gateway:
    url: https://llm.example.com/models/{model}:rawPredict
    format: vertex-raw-predict
    streaming: true
```

This format demands a URL ending in `/{model}:rawPredict`. For the streamed call, the server substitutes `:streamRawPredict` for `:rawPredict` on its own. The configured value keeps `:rawPredict`, so do not write the streaming suffix yourself. Without the `streaming` line, this format would also default to `false`.

**Case 4:** `format: anthropic-messages` with no streaming line.

This is the one format of the three that streams by default.

**What every case leaves out.** The snippets are fragments. A working file also needs `inference.credentials.supplier` and `inference.gateway.model_map`. The map converts each model ID that an agent can name into the ID that the gateway expects. It can be set only in the settings file, since no environment variable exists for it, and each value must be quoted in the same way as values in `inference.headers`.